A program director at a nonprofit wants an inventory of the shared workspaces that her staff have set up in Claude, oldest first, with a closer look at any that seem abandoned. Her volunteer developer asks which calls are available.

Projects in Anthropic's Compliance API use these endpoints:

```
GET /v1/compliance/apps/projects
GET /v1/compliance/apps/projects/{project_id}
DELETE /v1/compliance/apps/projects/{project_id}
```

The list call returns project metadata with filtering capabilities. Its results are sorted chronologically, time ascending, by `created_at`, so the oldest projects already appear at the top. The second call gets detailed information for a specific project. The third, `DELETE` on the same path, deletes a project for compliance purposes. For the inventory, the developer needs only the two `GET` calls: list the projects, then request details by `{project_id}`.